**Q: My rows in agent view used to show a done/total counter. Where did it go?**

It was replaced. Claude Code v2.1.161 made row summaries in agent view, the research-preview screen opened with `claude agents`, show a `done/total` count for parallel work items. That release also made the peek panel, where you check on a session and reply, name the longest-running parallel work item.

Then v2.1.205 changed row summaries to show the session's own one-line report instead of a `done/total` count or a raw tool invocation. The report was truncated at 64 columns in v2.1.205, and from v2.1.206 it filled the row's remaining width and truncated only at the terminal's right edge.